Jira Server/Data Center differs from Jira Cloud in four ways noted by the jira-api skill's endpoint reference in `anthropics/claude-tag-plugins`, a document that targets Cloud. Its API lives under `/rest/api/2/`. Authentication is Basic auth with username and password, or a PAT, a token sent as `Authorization: Bearer`. The `description` field and comments are plain text in wiki markup instead of ADF, the format Cloud uses. Users are identified by `name` in place of `accountId`.

```
Server/Data Center:  /rest/api/2/
Cloud platform API:  /rest/api/3/
```